**Q: `Versions.List` takes the plugin ID right after `ctx`, so I pass the plugin ID to `Versions.Get` in the same spot. Correct?**

That is a mistake. In the Anthropic Go SDK, the beta method `client.Beta.Organization.Plugins.Versions.Get` expects the version as its positional string argument, not the plugin ID. Its arguments are a context, `version`, and a params value of type `anthropic.BetaOrganizationPluginVersionGetParams`.

The call fetches a single version of an organization plugin through GET /v1/organizations/plugins/{plugin_id}/versions/{version} and returns `*anthropic.BetaPluginVersion` with an error. Because a plugin ID and a version are both plain strings, the Go compiler accepts either one in that position.

```go
// params is an anthropic.BetaOrganizationPluginVersionGetParams
v, err := client.Beta.Organization.Plugins.Versions.Get(ctx, version, params)
```